Still available but superseded within the Opus family: that describes the Claude model with a release date of May 28, 2026. Developers who run it today are encouraged by Anthropic to think about a move to Claude Opus 5.6, which is the current Opus model. The older model is Claude Opus 4.8, and its status is listed as "Active (legacy)".